A new hire follows a teammate's advice to open `/config` in Claude Code and stop long conversations from being summarized while she is away. Her version is v2.1.310, new enough for the **Idle compaction** row, which needs v2.1.302 or later, yet the row isn't there.

Two causes are worth checking. First, another source may set the `idleCompaction` key: managed settings, the `--settings` flag, or a project or local settings file. Such a value overrides user settings, so she has to change the key in that source, for example in the repository's `.claude/settings.json`.

Second, on versions before v2.1.314, including hers, idle compaction doesn't run where Claude Code can't fetch feature flags from Anthropic. In that case nothing needs turning off.